**When unpriced usage appears partway through a session**

A budgeted session can start normally and later pick up usage from a model that has no list price. From then on, Claude Managed Agents (beta) has no way to measure that session's spend against its cap. The session may pause, and a new `max_list_cost` will be refused. Work continues only after the cap is dropped with `"budget": null`, a step that cannot be undone on a session. The `stop_reason` shown for this pause is `budget_reached`.